Granularity, in Anthropic's orchestration mode example (Claude API, Python SDK, `claude-opus-5-6`), means how finely a task is split among parallel agents. The description of the custom `Workflow` tool says to scope each subtask to a distinct concern, component or question, and not to a line or a file section. The count should scale to what the user asked for. A focused review of a module of a few hundred lines rarely needs more than about ten subtasks, while a broad audit of a large codebase can justify more.